**Keeping long background out of `SKILL.md`**

When a custom skill for Claude needs lengthy background, such as a company's writing rules, putting all of it in `SKILL.md` crowds the main instructions. Move it to a separate file and cite that file's path in the step that depends on it, as in "For wording, follow `references/voice-and-tone.md`." Claude then opens the file only when that step requires it. Such files go in the skill's optional `references/` folder.

```markdown
# Voice and tone
- Write in the second person and the present tense.
- Prefer short sentences. Avoid exclamation marks.
```